`--bg` in Claude Code starts a background session, which you attach to later with `claude agents`. It cannot share a `claude` invocation with `-p` or `--print`. The print flag runs Claude Code non-interactively and never starts the interactive session that `claude agents` attaches to, so a job launched with both flags would be unattachable. Each invocation therefore takes either `--bg` or `--print`, but not the two together.